**Surveys: what sample size and timeline does the user-research skill in Anthropic's Design plugin give?**

A sample of 100+ and a time of 1-2 weeks. The user-research skill, one of the Design plugin's skills in Anthropic's knowledge-work-plugins repository, lists surveys as best for quantifying attitudes and preferences. That sample of 100 or more is the largest numeric figure among the skill's six research methods: user interviews and usability testing each call for 5-8 participants, diary studies for 10-15 and card sorting for 15-30. A/B testing has no fixed number, since its sample size is listed as statistical significance. On duration, the survey's one to two weeks matches what the skill gives for usability testing.